**Q: I just cloned anthropics/claude-cookbooks and I'm new to all this. I assumed the summarization folder was just one notebook. Is that all there is?**

No, the notebook is one of three items listed for the `capabilities/summarization` directory, which holds the "Summarization with Claude" guide:

- `guide.ipynb` is the main tutorial notebook.
- `data/` holds the data files used for examples and testing.
- `evaluation/` holds the evaluation scripts, which use Promptfoo.

The tutorial itself is in `guide.ipynb`, the material for trying the examples and running tests is in `data/`, and the scripts for evaluation have their own folder, `evaluation/`.